**Choosing a room ID for Zoom App state sync**

Participants in a collaborative Zoom App need a common room identifier so that their state changes reach one another. The identifier should match for everyone in the same meeting or room, and the meeting UUID has that property, although a breakout room carries a different UUID. For this reason the Collaborative Apps guide in the Zoom plugin for Claude (Anthropic's knowledge-work-plugins repository) takes the room identifier from `getMeetingUUID()`:

```javascript
const { meetingUUID } = await zoomSdk.getMeetingUUID();
```